An Enterprise admin who wants to disable remotely executing scheduled work, and also prevent members from setting up more of it in the cloud, can do both with one switch. In the new unified Claude experience (listed in admin settings as Chat and Cowork unified), that switch is the Scheduled tasks setting, found in Organization settings. Both restrictions hold across the organization while it is off.